A customer tells a platform that Anthropic approved their zero data retention (ZDR) application, yet their Claude API user profile shows no `active` status. With the application's state established, which is the first check, the platform moves to the second one and asks which organization this end customer (the platform's customer who applied) linked the user profile to. It should be the same organization that received Anthropic's approval.